Under **Restrict** and **Channel only**, two values of Claude Tag's **How should Claude work in channels with guests** setting, Claude announces guest changes in Slack. When the first guest joins a channel where it had been replying, it posts a short notice saying how it responds while guests are present. When the last guest leaves, another notice says it's back to the channel's usual setup. Claude doesn't post these notices in a channel shared across workspaces or with another company.